The bookkeeper at a landscaping company already uses Claude for everyday questions and would like to handle the company's accounts in the same place. Her hesitation is practical: she does not want an entry written to the books until she has looked at it.

Intuit's QuickBooks and Accountant Suite plugins fit both parts of that wish. They let businesses and accountants manage their books in Claude, and they let the user review changes before they are saved. For the bookkeeper, the order of work is what matters: a change to the books can be checked first and saved afterward. The Claude Resources page presents these plugins under its small business heading, in an entry titled "Bringing QuickBooks Financial Platform into Claude."